**Q: One service of ours calls the Messages API and another runs Managed Agents, both on Claude Platform on AWS. Do I need separate model allowlists for injecting instructions mid-session?**

A single allowlist covers both. Claude Platform on AWS offers mid-conversation system messages through the Messages API and through Managed Agents, on identical models: Claude Fable 5.2, Claude Fable 5.1, Claude Fable 5, Claude Opus 5.6, Claude Opus 5.5, Claude Opus 5, Claude Opus 4.8, Claude Sonnet 5.6, Claude Sonnet 5.5 and Claude Haiku 5.5.

The mechanics differ. In the Messages API, append a `role: "system"` message to `messages`. In Managed Agents, send a `system.message` event, which applies to that turn and all later turns. The agent's own `system` field cannot change during a session.